**Capping what an agent session can spend**

*I'm new to Claude Managed Agents and nervous about an agent running up a bill. My plan is a watcher that checks cost and kills the session at $5. Reasonable?*

Set a session budget and skip the watcher. In Managed Agents (beta), a budget is a hard cap on a session's spend, enforced at public list rates, and it is the recommended alternative to polling usage and stopping the session yourself.

The platform prices the session's consumption continuously. Once the list cost reaches the cap, each thread is paused before it makes its next model request. The budget's amount is expressed in cents, so your $5 limit is `"500"`. When a thread pauses at the budget, the session emits a `session.usage` event with the cumulative totals.